A new estimator at a shop where Fusion is not connected has to type up a part by hand from a customer's print. Field tables alone leave her unsure how a finished file should be laid out.

The geometry estimate contract in Anthropic's claude-for-manufacturing plugin includes a worked YAML example with sample data. It shows a path C2 part, meaning one that arrives with a drawing, built in Fusion from that drawing. Header fields come first:

```yaml
contract_version: 1
site: Fairview
inquiry_ref: "EH-RFQ-0912"
line_no: 1
part_number: PN-4471-B
geometry_path: C2
```

After the header come `model`, `stock`, `datums`, `features`, `setups`, `operations`, `tolerances`, `unreadables`, `questions_for_estimator`, `cost_down_proposals` and `approval`, in that order. The example closes with `approval.status: draft`, and `by`, `at` and `note` are null. She can follow the same shape, since the contract must be hand-authorable and every model-only field may be null.